Technical leaders who want executive buy-in and funding for modernization can build a business case around two quantities: what inaction costs and what transformation is worth. They also need a way to find opportunities that offer a high return on investment (ROI) and fit strategic business objectives. Anthropic states that its Code Modernization Playbook covers both tasks, offering strategies for spotting those opportunities and guidance on making the case.